**Q: As far as I can tell, `prefix_mismatch_behavior: "drop_block"` on Claude Opus 5.6 is a free pass for edited history. What's the catch?**

There are two costs. The setting, which goes in `thinking.block_binding` and needs the header `anthropic-beta: thinking-binding-controls-2026-08-01`, makes the API drop thinking blocks that fail the prefix check, meaning the `system` prompt, `tools`, or messages before them changed. First, the request succeeds without the reasoning those blocks held. Second, dropping blocks can raise output tokens. Treat it as a stopgap for running conversations where an edit can't be avoided. If you're partway through a migration to Claude Opus 5.6, you have another option: let the conversation finish on the model it currently uses, without applying the migration changes to it.